Changing `egress.mode` is disruptive once self-hosted Claude Managed Agents on Kubernetes is in use. This value in `cma-values.yaml` controls sandbox network access, and after a change to or from `closed` or `gateway`, existing sandboxes stop working. Replacing them deletes their `/workspace` files. Settle on a mode before you run real sessions.